# Timeline of a `/math-proof:siege` run: how the judge's brief changes

The siege skill of the math-proof plugin for Claude Code attacks one hard mathematics problem in rounds. In each round a judge sub-agent writes queries for independent workers and keeps a ledger of claims marked PROVED, REFUTED or OPEN. The judge receives a plan brief whose placeholders are filled according to the round number r.

**Before round MIN_ROUNDS.** `{CONCLUDE_RULE}` holds the strict version. The judge may conclude only when the ledger shows the headline goal settled as a PROVED or REFUTED line tagged [GOAL], written "PROVED: [GOAL] …", together with at least two PROVED lines tagged [AUDIT], which record certifications of the proof.

**From round MIN_ROUNDS.** `{CONCLUDE_RULE}` switches to a different text. If the judge raised the goal in an earlier round and the raised statement has not yielded, it may now conclude on the goal already proved by re-stating that goal as the newest [GOAL] line.

**From round ESC_ROUND.** `{ESC_SUMMARY}`, empty until now, adds four rules for the running summary: (i) Standing results, (ii) Dead ends, (iii) The chain and the missing statement, and (iv) Progress test. Rule (iii) asks for the judge's own mathematics, so the judge first writes the file with its carried-forward material and rules (i)–(ii). A message spent only thinking can be cut off, and anything unwritten is lost.

**Round MAX_ROUNDS−1.** `{HORIZON}`, empty through round MAX_ROUNDS−2, now says: "So at most one further round can run after this one."

**Round MAX_ROUNDS.** `{HORIZON}` announces the final round, whose query results go straight to the proof-writing steps. A judge whose raised goal has not yielded is told to return to the proved goal and conclude rather than let the rounds run out.